Working on project files for the Rill business intelligence platform is enough to bring in the relevant skills, because they load automatically in that situation. Direct invocation through a prompt, such as "Add an incremental model that ingests data from S3", is the other route. Both ways of reaching the skills apply to the Rill plugin in the Claude marketplace.